**Legal aside, purely on mechanics: our cloud team wants to pull Anthropic's IAM roles today and tidy up the Claude side next week. Does the sequence matter?**

It does, and that plan runs it backwards. For a customer-owned Amazon S3 bucket used with Enterprise Frontier Safeguards (EFS, in beta), the Admin API sequence is:

1. Detach the bucket from each workspace.
2. Keep the bucket while it drains.
3. Delete its External Storage, which is Anthropic's record of the bucket.
4. Remove Anthropic's access.

Removing the IAM roles is how step 4 is done, so it has to wait for the other three. Ask the cloud team to leave both the bucket and Anthropic's access untouched until the External Storage delete has finished.